**Checking, previewing and downloading Jira attachments**

Before uploading to Jira Cloud, an agent can check whether attachments are enabled and what the max size is through `GET /rest/api/3/attachment/meta`. For an existing file, metadata comes from `GET /rest/api/3/attachment/{id}`, and `DELETE` on that path removes it. Image previews, and only image previews, are served by `GET /rest/api/3/attachment/thumbnail/{id}`. Getting the actual file means following a 303 redirect, which in curl requires the `-L` flag; the jira plugin in Anthropic's claude-tag-plugins repository gives that download endpoint as `GET /rest/api/3/attachment/content/{id}`.